**Before adopting spend-capped agent sessions: platforms, header, retention**

Developers on the Claude API, Claude Platform on AWS or Claude Models on Google Cloud (Anthropic managed) can cap an agent session's spend, in beta on all three. Because a session is a stateful resource, its transcript remains until it is deleted. Zero data retention (ZDR) eligibility is limited to self-hosted Managed Agents under Legacy ZDR. The capability is the session budget in Claude Managed Agents, whose beta header is `managed-agents-2026-04-01`.